Speed and low cost are the reasons behind the usual model choice for sub-agents in Anthropic's Agent SDK workshop (anthropics/agent-sdk-workshop, Python). Heavy reasoning is the exception: only a sub-agent that needs it should be bumped up to sonnet or opus. For other delegated specialists, including the workshop's translator example, the recommendation is to set the `model` field of the `AgentDefinition` to `"haiku"`:

```python
model="haiku"
```